An executive assistant wants to edit the standing instructions that she gave Claude, but the Cowork page is missing from Settings in Claude Desktop. The shortcut that she used for small jobs does nothing either. Her employer provides the app through a third-party (3P) deployment.

Both changes arrived in Claude Desktop v19.9903.0 (2026-12-10). For 3P deployments, the release removed the Cowork page from Settings. Its settings moved under Desktop app, and Global instructions moved to Your Claude. The release also removed the Quick task button, the "Open as quick task" option, and its keyboard shortcut.

She opens Your Claude to edit her Global instructions and looks under Desktop app for the other former Cowork settings. The quick task shortcut does nothing because it was removed along with the button.